**Decision guide: which parts of scientific-problem-selection fit your role**

The scientific-problem-selection skill in Anthropic's Bio-Research plugin (knowledge-work-plugins repository) contains nine component skills. In workflow order, they generate an idea (1), evaluate feasibility (2), define success metrics (3), determine flexibility (4), plan execution and evaluation (5), prepare for failure modes (6), provide pivot strategies (7), synthesize a coherent plan (8) and orchestrate the complete workflow (9). They can be run independently, sequentially or iteratively, and the skill suggests a different selection for each kind of user.

**If you are a graduate student**, you are the primary audience. Use the framework when choosing a thesis project or facing qualifying exams and committee meetings. Concentrate on Skills 1-3 (ideation, risk, impact) and add Skill 9 for the complete workflow. Allow 2-4 weeks for comprehensive planning.

**If you are a postdoc** starting a new position, planning independent projects or applying for fellowships, use all the skills, with emphasis on independence and risk management. The suggested timeline is 1-2 weeks of intensive planning.

**If you are a principal investigator** with a new lab, a new direction, trainees to mentor or a grant cycle ahead, focus on Skills 1, 3, 4 and 6 (ideation, impact, parameters, adversity). Your use is ongoing and is meant to be integrated into lab culture.

**If you are a startup founder** at company inception, weighing a pivot or preparing investor pitches, take Skills 1-4 (ideation through parameters) together with Skill 8 (communication). Spend 1-2 weeks on initial planning and revisit it quarterly.